**Keeping only the tool call throws away why it was made**

To shrink its history, a developer's loop copies just the `tool_use` block out of Claude's reply and sends it with the result. The Claude API may accept the request without complaint, but the reasoning that led to the call is gone. That matters because the next output is a continuation of the response Claude already began. The fix, for thinking with tool use, is to resend the assistant message unchanged, thinking blocks and all, so Claude continues from its reasoning.